A controller has a colleague's proposed ledger-consolidation rule in front of him and types into Claude Code, "how many transactions would this rule catch". He is unsure whether he needs a special command.

With the TRES Finance plugin installed, ordinary wording like his is meant to trigger the tres-rollup-review skill, which measures the exact sub-transaction impact of a TRES rollup rule and flags problems. The skill's description lists the phrases it should respond to, including:

- "review this rollup rule"
- "what would this rollup rule actually match"
- "preview the rollup impact"
- "how many transactions would this rule catch"
- "validate my rollup rule"
- "check my pending rollup rules"

These requests all concern a rule that already exists as a proposal or a pending request. A request to design or propose new rollups should go to tres-rollup-rules instead, and tres-rollup-review requires the TRES Finance MCP connector.